Zero results came back when a ski-resort operator's admin tool searched for the snow-report channel using one resort's Slack workspace ID and the channel's ID. Staff at every resort in the company's Slack Enterprise Grid share that channel, and they insist that Claude was configured there.

Both can be true. In the Claude Tag API (a beta limited to Claude Enterprise organizations), an empty list from List Slack Channels filtered by `slack_workspace_id` and `slack_channel_id` says that the channel isn't set up under those particular IDs. "Set up" means that Claude Tag holds a settings record. An empty List Slack Workspaces lookup reads the same way for a workspace.

A channel shared with a whole Grid might be stored under the Grid's ID instead of a single workspace's. The tool should allow for that case before it tells anyone that the channel has no record.